Can a developer change a custom Agent Skill from `sales-report` to `revenue-report` by editing the frontmatter and uploading the folder as the next version? On the Claude API the answer is no. An uploaded Skill's existing name stays fixed through version updates, so the new bundle still has to say `sales-report`. The rule is that the `name` field in the new version's `SKILL.md` must be identical to the Skill's current name.